**Reconstructing who got which piece of the job**

*A teammate insists a Claude Managed Agents dynamic workflow is a black box, and that only the agent can say how my 200 documents were divided up. Is that right?*

Your teammate is right about the workflow's text and wrong about the division of work. In Claude Managed Agents (beta), the API never returns the workflow itself, but the run's events and threads show how it split the job. The `workflow_run.created` event holds the names and descriptions of the run and its phases. Each thread shows the input it started with, in an `agent.thread_message_received` event on its own stream. From those you can see the stages and what each thread was first told, all without paying for a turn.